**Design note: state and control flow in `MCPClient`**

This note records how the Python chatbot from the Model Context Protocol (MCP) client tutorial is organized. The program connects to an MCP server and lets Claude, configured as `claude-haiku-5-5`, call the server's tools.

**State.** The server connection, the tool list and the conversation all live in the `MCPClient` class. Creation of the Anthropic client is deferred until first use. Without an API key, the program can therefore still connect and list tools, which lets you check the connection first.

**Protocol version.** The client picks the newest version supported on both sides. Older servers remain usable through a fallback to the `2025-11-25` handshake.

**Per-query flow.** A query joins the conversation, which goes to the model together with the tool descriptions. The model decides whether to use tools and which ones. Requested calls are executed through the server and their results returned, and this exchange repeats until the model stops asking or `MAX_TOOL_TURNS` rounds have passed. The user then sees the natural language response. Within a turn, all tool calls run first and one message answers them all.

**Memory and controls.** History persists from one query to the next so that follow-up questions work. Typing `clear` starts over with a new conversation, `quit` exits, and Ctrl-C halts the program at once.

**Failure isolation.** A query that fails is reported and the session carries on:

```python
history_length = len(self.messages)
try:
    response = await self.process_query(query)
    print("\n" + response)
except Exception as e:
    del self.messages[history_length:]
    print(f"\nError: {str(e)}")
```